When an agent session in the Python Agent SDK uses up its `max_turns` allowance, two things happen in order: the stream yields an error result, and then an exception is raised out of the loop. The turn limit is only one example, as the same sequence follows other error results. An unguarded `async for` lets the exception propagate, which is why the loop belongs inside `try`/`except Exception as error`. This behavior applies to a single-shot `query()` call.

```python
try:
    async for message in query(prompt=prompt, options=options):
        ...
except Exception as error:
    print(f"Session ended with an error: {error}")
```